Mei tightened her company's folder restrictions at 6 p.m., when half the team had already closed their laptops with tasks running on Linux servers. She needs to know which rules those unattended tasks follow tonight.

In Claude Desktop SSH remote sessions on Linux or macOS hosts, a Claude Code engine started by Claude Desktop 6.6395.0 or later can check paths against `allowedWorkspaceFolders` itself when the app doesn't answer. After a change to the list or its read-only entries, engines fall into two groups. Engines that Claude Desktop can reach are told to stop checking paths themselves, once Claude Desktop has read the change. Engines that haven't been told, for example while Claude Desktop is disconnected, keep checking paths against the old list.

The sessions behind closed laptops are in the second group. Mei can end those old engines herself.